`check.py` is the checking script in Anthropic's Ship Your First Managed Agent workshop, found in the anthropics/cwc-workshops repository. It runs the real agent against the live API. For that reason the workshop's README tells participants to expect each check, and each question put to the agent, to take between one and three minutes.